The investment-proposal skill in Anthropic's anthropics/financial-services repository states a firm condition in its important notes: "Compliance must review before presenting to prospects". The skill, part of the meeting-prep-agent plugin, drafts proposals for prospective clients. It also advises on timing, saying to follow up within 48 hours with the proposal and a clear next step.